Picture a service that trusts anything arriving from your network, listening on a port that you allow for workload authorization grants (beta) in self-hosted Claude Managed Agents. A person able to save an agent or start a session could have the server send MCP requests to any path there. Such a port must never be allowed. Both the MCP server owner and the authorization server owner need to confirm beforehand that the ports grants need have no such service, and setup halts without both confirmations. Listing exact URLs in `urls` doesn't restrict these requests.